To keep the definition of the Model Context Protocol (MCP) method `tools/call` short, its `params` field can name a type instead of spelling out fields. In TypeScript:

```ts
export interface CallToolRequest extends Request {
  method: "tools/call";
  params: CallToolRequestParams;
}
```

The fields live in a separate top-level schema:

```ts
export interface CallToolRequestParams extends RequestParams {
  name: string;
  arguments?: { [key: string]: unknown };
}
```

Splitting the request into these two interfaces is the decoupled definition approach of SEP-1319, the finalized proposal created on 2025-08-08.